**Q: We've integrated with Anthropic's beta Compliance API for review notices, and I'm now modeling the ones saying Anthropic took action. What actions can such a notice report?**

The type to model is `BetaComplianceReviewNoticeAction`, which is the action that an `action_taken` review notice reports. Anthropic's documentation defines it as one of three types:

- `BetaComplianceReviewWarningLetterAction`
- `BetaComplianceReviewOrganizationBannedAction`
- `BetaComplianceReviewOtherAction`

Don't treat those three as final. According to the documentation, new types can appear, and callers should accept a type they don't know. That instruction holds even though one of the documented types is named `BetaComplianceReviewOtherAction`, so your model needs room for an action type outside this list.